Six months after her promotion to head chef, Amara must formally evaluate her sous-chef, Leo, and she has never written such a document. She needs to know what belongs in it and in what order.

The manager review template of the `performance-review` skill, part of Anthropic's human-resources plugin, answers both questions. She requests it with `/performance-review manager` followed by Leo's name.

After the period and the manager's name, the template opens with an overall rating of Exceeds, Meets or Below Expectations and a performance summary of 2-3 sentences. Key Strengths comes next, each strength paired with a specific example. Areas for Development follows, each area with specific, actionable guidance. Goal Achievement is a table of goal, rating and comments. Impact and Contributions describes Leo's biggest contributions and his impact on the team or organization. The review closes with a Development Plan and a Compensation Recommendation.